**True or false: once the Compliance API is disabled, the Activity Feed records absolutely nothing.**

False, though nearly true. Other activity does stop being recorded while the Compliance API is off, with two exceptions.

The first is the disable itself. Turning the Compliance API off in Claude Console is logged as an `org_compliance_api_settings_updated` activity, which shows who made the change and when. The second is Access Transparency events: if your organization is enrolled in Access Transparency, these continue to be recorded during the off period.

Code that reads the feed therefore shouldn't assume an off window contains zero events. It also shouldn't treat those few entries as proof that normal recording continued, since the unrecorded activity can't be recovered later.